**Who decides whether a merge stays**

The person, not Claude, settles the fate of a merged pair of subagents, by answering "Keep it and go on to <next item>? keep and go on / keep and stop / fix / revert". To inform that answer, Claude supplies a reasoned recommendation (keep, fix, revert or more reps), the comparison table, changed tasks with causes from their traces, moved routes, skipped work, main-prompt edits, and an `estimate.py` token estimate for the next item. Afterwards `PLAN.md` gets the item ticked, along with the numbers and the decision. This is the check-in in step 2 of Anthropic's single-agent-loop-kit.